An associate has a software company to price and is unsure how to phrase a request that covers price, borrowing and the firm's past research at once. With the Databricks connectors added to Claude, one plain-English message can carry all three. Claude Academy's Databricks tutorial offers this example prompt:

```
We're evaluating TechCorp acquisition (SaaS, $45M revenue, $12M EBITDA). What's a fair valuation and how much debt can we support? Include previous due diligence records in your analysis.
```

The prompt supplies the sector and key figures, and each request matches a Databricks resource in the example firm. Valuation can draw on market comparables through Genie, which translates questions into SQL. Debt can draw on a Unity Catalog function that the firm defined. The due diligence records can be reached through AI Search, the semantic search over indexed documents.